**Planning note: when updates reach users of Claude Desktop v20.12914.0**

Plugins, project files, and settings reach a user's computer on different schedules. Claude Desktop v20.12914.0 (2026-12-31) changed all three for third-party (3P) deployments.

*Plugins: about daily.* Marketplaces that users add in the Claude tab got a "Sync automatically" option, on by default for new marketplaces. Plugins that users hadn't changed updated roughly once a day, including any new hooks and programs. An administrator who wants the sync off has two settings to choose from. `disableNonessentialTelemetry` kept it off. `disableAutoUpdates` did too, but it also stopped app updates, so it suits only a deployment that wants both stopped.

*GitHub files in projects: with Sync.* Users could add files from a GitHub repository to a project on their computer, and Sync got the newest version. The organization had to provide the built-in GitHub connector, and `projectCoordinatorEnabled` had to be off.

*Settings that arrive with an enforced restart: possibly later than the timer says.* The restart follows `relaunchEnforcementHours`, which was 24 if unset. From this version it waited up to 6 hours for uploads, imports, and Terminal commands, and up to 6 more while a Mac's keychain was locked, not counting sleep. On a Mac with the value unset and both waits running in full, that adds 12 hours to the 24, and changed settings could apply that much later. Setting the value to `0` meant that the restart didn't wait for these.